**Repo name or repo ID in my Workload Identity Federation rule? The name is a lot easier to read.**

Use the ID. Someone can reuse a name after a rename or a deletion, so claims that hold IDs are the safer match. A Claude API federation rule decides which workload tokens can be exchanged for an access token, and you pin it with `claims` that identify the workload: the repository, its owner, the branch or environment, and the event that started the run.

For GitHub Actions, the `match` argument of an `anthropic_federation_rule` in Anthropic's Terraform provider looks like this:

```hcl
match = {
  claims = {
    repository_id       = var.github_repository_id
    repository_owner_id = var.github_repository_owner_id
    ref                 = "refs/heads/main"
    event_name          = "push"
  }
}
```